**Allow for this task** is an approval choice in Claude Desktop on third-party (3P) 20.3155.0 or later. It's offered in a task when Claude asks to create a design or a slide deck, save one, or upload a file to one. After the user chooses it, Claude doesn't ask again in that task for the same kind of change to any of the user's designs and decks, within certain limits.